A Claude Managed Agents (beta) multiagent setup, in which a coordinator agent delegates to other agents inside one session, is built in stages, and the first two come in a set order. Stage one gives the agent a roster (the list of agents it may delegate to) holding nothing but `{"type": "self"}`, so it can hand self-contained sub-tasks to copies of itself. Stage two creates another agent on a cheaper model, such as Claude Haiku 5.5, and adds it to that roster to take over the searching, reading and extracting.